A support manager uses an AI assistant to summarize threads and draft updates, yet her staff still sort every incoming ticket by hand. She wonders why delegating the sorting itself seems harder to get right.

Anthropic's Atlassian case study describes the same gap. Chat still leaves the work to a person, and Atlassian's customers want to hand consequential, repeatable jobs to agents: first-line review of incoming contracts, triaging support tickets and surfacing new sales leads. That sets a higher bar than chat, because the agent has to use Atlassian's capabilities from inside the product, as a person does, for the business to trust the result. Sherif Mansour, Atlassian's Head of AI, called making those capabilities usable by agents "the next muscle" and asked, "How do I make sure agents are an equivalent customer of our software?"